**The five-step RAG flow in "Claude with Google Cloud's Vertex AI"**

The basic RAG (retrieval-augmented generation) flow in the Claude Academy course "Claude with Google Cloud's Vertex AI" finds the parts of a document that are relevant to a user's question. It runs in five steps:

1. Chunk the text by section.
2. Generate an embedding, a numerical vector that captures meaning, for each chunk.
3. Store the embeddings in a vector database.
4. Generate an embedding for the user query.
5. Search the vector database for the most relevant chunks.

The course implements all five steps in Python.